**Turning a PNG file into input for Claude on Amazon Bedrock**

Getting a PNG from disk to Claude begins with reading the file in binary mode, which in Python means opening it with `"rb"`:

```python
with open("image.png", "rb") as f:
    image_bytes = f.read()
```

Those bytes are then wrapped in a dictionary that also states the format, and the question travels next to it as text. Both items belong in the user message:

```python
[
    {"image": {"format": "png", "source": {"bytes": image_bytes}}},
    {"text": "What do you see in this image?"}
]
```

The first dictionary is the image part used with Claude on Amazon Bedrock, and the second is the text part.